**Filtering and summary functions in qc_core.py**

`qc_core.py` in the single-cell-rna-qc skill (Bio-Research plugin, Anthropic's anthropics/knowledge-work-plugins repository) has three functions for filtering and reporting on an AnnData object `adata`:

```python
filter_cells(adata, mask, inplace=False)
filter_genes(adata, min_cells=20, min_counts=None, inplace=True)
print_qc_summary(adata, label='')
```

`filter_cells` applies a boolean mask to filter cells, `filter_genes` filters genes by detection, and `print_qc_summary` prints summary statistics.